**Trying to match a whole top-level domain in Claude Tag**

Covering an entire top-level domain with one wildcard isn't possible in a Bundle's domain entry (an allow or block rule): a host such as `*.com` gets refused. A single-word name fails as well, because a name needs a dot, which rules out `localhost`. Both refusals come from the Claude Tag API, the beta interface for Claude Enterprise organizations, and both concern values in the entry's `hosts` list.